Ingrid is building an agent that summarises her startup's internal finances for her co-founders. She has the real figures open in another window and asks whether the first version needs them or whether invented numbers would do.

The launch-your-agent skill from Anthropic covers sensitive inputs in the inputs step of its founder interview. It tells Claude to remind the founder that the Claude Managed Agents sandbox and Anthropic store session data, which the guide abbreviates as "no ZDR". It also says synthesized data is fine for v0, the first version of the agent.

Ingrid can therefore start with made-up figures laid out like her real sheet. The guide gives matching advice for sensitive test cases: use real data only if the founder is comfortable, and otherwise hand-redact it or synthesize look-alikes, because "the structure matters more than the values."